**The promptable offering test**

Two features together make a product built on Claude a *promptable offering*: people outside the company prompt the model, and they get open-ended responses. The term matters because it decides how far an application for Enterprise Frontier Safeguards (EFS) made in Anthropic's Verification Portal reaches.

The starting rule is that EFS serves an organization's own internal use, unless Anthropic approves the company to offer EFS to its customers. Outside users are still no obstacle to applying. The application covers internal use in every case, and the product is then judged on its own.

When the product is not a promptable offering, the application covers it as well. The company sets up EFS with one user profile for the whole application.

When the product is a promptable offering, the application leaves it out. Each customer then has to apply for EFS or for Legacy zero data retention (Legacy ZDR). The exception is a vendor that Anthropic lets check customer eligibility itself. A company that a software vendor has asked to apply does not use the standard application; it follows the process called "Apply from a vendor's link".

As an illustration, take a writing assistant in which subscribers type any request and read the model's open-ended reply. It meets both conditions, so the vendor's application covers the vendor's internal use but not the assistant, and the customers apply themselves unless the exception holds.

EFS is a beta offering. It is available under the company's agreement with Anthropic, such as the Internal use only terms, the Commercial Terms of Service and the Service Specific Terms.